**Taking a pull request from number to verdict**

An open-source maintainer follows the same routine for every contribution: open it, read the changes, run the checks, decide. He would like to type only the pull request number and have Claude Code follow those steps. The plugin-dev plugin's command-development skill (anthropics/claude-plugins-official) shows a slash command for this under the name "Workflow Pattern".

Its frontmatter has `argument-hint: [pr-number]` and `allowed-tools: Bash(gh:*), Read`, which allow `gh` commands and the Read tool. The number arrives as `$1`, and ``!`gh pr view $1` `` runs inline to fetch the pull request before Claude processes the prompt. The remaining steps direct Claude to review changes, run checks, and approve or request changes.

```markdown
---
description: Complete PR workflow
argument-hint: [pr-number]
allowed-tools: Bash(gh:*), Read
---

PR #$1 Workflow:

1. Fetch PR: !`gh pr view $1`
2. Review changes
3. Run checks
4. Approve or request changes
```